A sports science student, Kwame, is comparing fitness integrations for a class presentation. He has sorted each one's functions into those that read data and those that write it, and three entries on one list fit neither column. He wonders what they are.

The list belongs to the Hevy plugin for Claude. Hevy is a mobile app for tracking gym workouts, and its plugin gives Claude a set of tools, each a named function. Three of those tools are rendering tools:

- `render_hevy_plan`
- `render_hevy_routine`
- `render_hevy_workouts`

Their names point to one each for a plan, a routine and workouts. On the Hevy page of the Claude marketplace they appear at the end of the tool list, after tools such as `get_user_workouts` and `create_hevy_routine`. Kwame gives them a third column.